**Q: I figured I could put `mailto` and `tel` in Allowed link URIs so the contact buttons in my MCP App skip Claude's confirmation. Any scheme works there, right?**

Both would be rejected. In a Connectors Directory listing, a custom-scheme entry in **Allowed link URIs** (the field for destinations that `ui/open-link` requests can open without the modal) must name a scheme your own application registers and owns. Generic, browser-internal and platform-reserved schemes are refused. That group includes `http`, `https`, `file`, `data`, `javascript`, `blob`, `mailto`, `tel`, `sms`, `intent`, `android-app`, browser-extension schemes, and Windows shell schemes such as `search-ms` and `shell`. For web pages, list a full HTTPS origin such as `https://example.com` instead of the scheme `https`.